**Worked example: preparing a pull request with PR Review Toolkit**

A developer has finished a change and wants it reviewed before opening a pull request. She uses PR Review Toolkit, a plugin from the Claude plugin marketplace on claude.com that bundles six specialized agents for thorough pull request reviews. Its marketplace listing showed 114,856 installs.

She is unsure whether her tests reach the unusual inputs, so she begins with a narrow request:

> "Check if the tests cover all edge cases"

Because the plugin's agents activate according to the request, this one triggers PR Test Analyzer. That agent finds gaps in test coverage and ranks the missing tests by impact, which gives her an order in which to write them.

Once the tests are in place, she asks for the broad review:

> "Review my code before I create this PR"

A prompt like this runs a comprehensive quality check across every review dimension in the toolkit. One of those dimensions is simplification, which belongs to Code Simplifier. That agent suggests improvements to clarity, and its suggestions preserve the code's functionality, so they aim at readability without changing what the code does.

The example uses PR Review Toolkit in both ways it responds to prompts: a focused request aimed at a single agent, followed by a general request that covers all dimensions at once.